**Q: We deploy our Claude Enterprise MCP tunnel with `kubectl apply`. I assumed every install runs the setup component, so how do I trigger it with a new setup token?**

That assumption doesn't hold for your deployment. An MCP tunnel install has a certificate option, and setup doesn't run when the option chosen is your own server certificate. Deploying with `kubectl apply` requires exactly that option, so there is no setup run for you to trigger.

The rule follows the certificate option. A Helm, Argo CD or Docker Compose install that supplies its own server certificate doesn't run setup either. If yours is a research preview tunnel in claude.ai, these repair instructions apply only on release 3.0.0 or later.